A correctly registered OpenTelemetry tracer provider can still receive nothing from the Anthropic Java SDK, and requests can still reach the Claude API without trace context. In either case, look at which library versions the build actually resolves, since some other dependency may be holding one too low. The fix is an upgrade to 1.57.0 or a later release, and the library to upgrade is `opentelemetry-api`.